**Q: My guess is that most proposals lose points for clumsy writing. Is that the top scoring failure?**

Not according to the drafting reference for grant-rfp-writer, a skill in Anthropic's Small Business plugin. It names the single most common scoring failure as a well-written section that answers an adjacent question instead of the one that was asked. The prose can be polished and still miss the requirement. The reference's instruction is "Answer the question that was asked," and its remedy is procedural: after drafting, re-read the solicitation's requirement and check the draft against it literally.